A chaining workflow splits a large task into smaller steps that run in order. For a social media marketing tool that creates and posts videos, a chain built with Claude can have six steps:

1. Find related trending topics on Twitter.
2. Select the most interesting topic (using Claude).
3. Research the topic (using Claude).
4. Write a script for a short format video (using Claude).
5. Use an AI avatar and text-to-speech to create a video.
6. Post the video to social media.

Three of the six steps use Claude.